When a Claude Code session runs on a model ID that Claude Code doesn't recognize, it works from an assumed context window. Earlier releases let the session grow beyond that window, but as of 2.1.223 auto-compact keeps it inside. Anyone who wants the earlier behavior back can set `CLAUDE_CODE_DISABLE_UNKNOWN_MODEL_WINDOW_ENFORCEMENT=1`.